A developer at a freight company is modernizing a billing system and wants to handle routine steps, such as queuing the next command or halting busy agents, without typing each one. The live progress pane of the Code Modernization plugin for Claude Code, an early-access feature in the GitHub repository anthropics/claude-plugins-official, has six kinds of buttons for this:

- **put in prompt** places the step under **Next** in the prompt box.
- **sign the brief** opens the sign-off dialog and appears while the brief is unsigned.
- **review rules** opens the deck of business-rule cards.
- **stop the run** interrupts the turn and appears while agents are working.
- **hide** closes the pane, and **show pane** brings it back.
- **system 1/2** follows the next system and appears when the workspace holds more than one.

Three of them are conditional, so a missing button usually reflects the state of the workspace.